**Daily brief: how sources are read**

The Daily brief agent, from Anthropic's `anthropics/claude-quickstarts` repository, is instructed by its `agent.md` to read each source starting ten minutes before that source's bookmark. A bookmark is the saved position, kept in `bookmarks.json`, where a source was last read. If reading a source fails, the instructions say its bookmark stays where it was and the brief names it as unreadable.